**`requests.get` in the Claude Cookbook web page summarizer**

`requests.get`, from the Python `requests` library, downloads the page in the Claude Cookbook recipe "Summarizing web page content with Claude Haiku." The application performs this fetch itself, before any call to the Claude API. It passes the page's `url`, a `headers` dictionary of HTTP request headers and `timeout=30`, then checks the status code.

```python
import requests

response = requests.get(url, headers=headers, timeout=30)
if response.status_code == 200:
    page_content = response.text
else:
    print(f"Failed to fetch the web page. Status code: {response.status_code}")
    exit(1)
```

Only a 200 status sets `page_content`. Any other status is printed, and the program stops with `exit(1)`.